Midway through a call, a developer tells Sofia, the company's systems administrator, that his group's Claude Code setup looks wrong. She has a terminal open and wants to see the stored configuration right away, without writing a program.

One curl command against the Claude API endpoint Get RBAC Group Claude Code Managed Settings retrieves it. Sofia sets `RBAC_GROUP_ID` to the RBAC Group's ID (prefixed `rbac_group_`) and `ANTHROPIC_API_KEY` to an organization-level Admin API key with the `read:claude_code_managed_settings` scope:

```bash
curl https://api.anthropic.com/v1/organizations/claude_code/managed_settings/rbac_groups/$RBAC_GROUP_ID \
    -H 'anthropic-version: 2026-10-21' \
    -H 'anthropic-beta: ce-claude-code-managed-settings-2026-10-06' \
    -H "Authorization: Bearer $ANTHROPIC_API_KEY"
```

A 200 response is JSON whose `settings` field holds the group's settings document. The `anthropic-beta` line must stay, since a request without it returns `404`. The Claude Code Managed Settings API is in beta and available to Claude Enterprise organizations only.